**Q: We registered our bucket and got `org_external_storage_created`. That means External Storage is active, right?**

Not by itself. External Storage is a storage bucket that an organization owns and registers, and `org_external_storage_created` in the Claude Compliance API records that registration. Activation is a separate event: `org_external_storage_activated` records that the organization activated its External Storage after the storage passed verification. If the organization later deletes its External Storage, the feed records `org_external_storage_deleted`.

To check for activation, filter the activity feed on that type:

```
GET /v1/compliance/activities?activity_types[]=org_external_storage_activated
```